**Lifecycle hooks but no listed events on Android in Zoom's React Native wrapper**

A developer who looks for emitted events on Android in the Zoom Meeting SDK React Native wrapper will currently find nothing listed, even though lifecycle hooks are exposed. The native bridge notes of the Zoom plugin (a partner-built plugin for Claude in the GitHub repository anthropics/knowledge-work-plugins) put it this way: "Exposes lifecycle hooks but event emitter list is currently empty in bridge." The component being described is the wrapper's native layer for that platform, the Android bridge.